**`thinking.type.adaptive` and `output_config.effort`, as named in a 400 error**

`thinking.type.adaptive` and `output_config.effort` are the two settings that Claude Opus 5.6 points to when it rejects a thinking budget. A Messages API request containing `thinking: {"type": "enabled", "budget_tokens": N}` fails with status 400 and this text:

```text
"thinking.type.enabled" is not supported for this model. Use "thinking.type.adaptive" and "output_config.effort" to control thinking behavior.
```

Following the message means changing the type to `"adaptive"` and swapping the budget for an effort level.